**A first message with no special syntax**

Ines manages a community garden and has a twelve-page grant application to tighten. She has put off trying an AI tool because she assumes it needs carefully engineered commands.

Claude, the AI assistant made by Anthropic, takes requests in plain language. It can read documents, draft and edit, work across a person's tools and reason through hard problems. Ines can attach the application so that Claude has more to go on, then write what she wants in ordinary sentences.

If she isn't sure that her request is clear, she can add, "Ask me questions before you start." Her first prompt doesn't have to be perfect either. When an answer isn't quite right, she says so, for example "That cut too much from the budget paragraph," and Claude adjusts.